An accountant who codes on weekends built a receipt-sorting script with the OpenAI SDK and pointed it at Claude through the OpenAI SDK compatibility endpoint. To let the model judge for itself when a messy receipt needs more thought, she borrowed this setting from a Messages API example:

```json
{
  "thinking": {"type": "adaptive"}
}
```

Her next run stopped with a 400 error.

The value is spelled correctly. `"adaptive"` selects adaptive thinking, in which Claude determines whether and how much to think, and the Messages API accepts it on models such as Claude Opus 5.5. Through OpenAI SDK compatibility, however, `"adaptive"` returns a 400 error.

She has two ways forward. The script can stay on the compatibility endpoint and replace `"adaptive"` with one of the thinking values that work there. It can also send its requests to the Messages API with `messages/create`, where the setting shown is valid on Claude Opus 5.5.